Per-model figures for the Claude API change with each model release, so a savings estimate has to rest on freshly fetched pages. A developer working out what batching or a model change could save retrieves two of them beforehand. One supplies per-model prices in place of remembered rates, which are never to be used: Anthropic's Pricing page. The other is the platform guide titled "Optimizing for cost and intelligence".